An internal auditor finds a PDF in an outside storage folder and wants to know whether it is the same file that someone sent out of Claude last week. The Compliance API never records the exported file itself, but it records a fingerprint made for this comparison.

In the activity feed (`GET /v1/compliance/activities`), a `claude_file_exported` activity can carry `file_sha256`, the SHA-256 digest of the exported file's bytes in lowercase hex. The auditor computes the SHA-256 digest of her copy, writes it in lowercase hex and looks for the activity with the same value. The field is set when `export_destination` is "connector", meaning the file went to an MCP server, unless the organization has a customer-managed key. Outside those conditions she should not count on a digest being there.